Computer use with Claude follows standard tool use pricing, and it keeps consuming tokens after the tool is declared. Screenshot and zoom images that come back in tool results are billed as image input. Tool execution results returned to Claude consume tokens as well. A request may also include the bash tool or the text editor tool next to computer use, and in that case those tools bring token costs of their own.